You may open a memory store after stopping a self-hosted Claude Managed Agents (beta) worker mid-session and find the agent's fresh and edited files saved, the store directories gone from the host, and a memory the agent had removed still listed. That combination is expected. The removed memory would have disappeared only if a previous sync had carried it out, because the shutdown of a canceled worker transmits no deletions.